Extended output is a batch-only beta on Claude Platform: the Message Batches API is the sole place it works. With the `output-300k-2026-03-24` header, a single request can produce as many as 300,000 output tokens. Its intended uses are long single-turn responses, including book-length drafts, technical documentation, exhaustive data extraction, large code scaffolds and long reasoning chains. The chosen model needs a batches ceiling in the output limits table, and Claude Opus 5.6 and Claude Sonnet 5.6 fail above 128,000 output tokens.